**Q: With the gopls plugin installed, can I just ask Claude for things in ordinary English?**

Yes, plain requests are how the Go LSP (gopls) plugin for Claude Code is used. Its marketplace listing gives two sample requests for Go code tasks:

- "find all references to this function"
- "refactor this struct"

According to that listing, once the plugin is installed Claude uses gopls, the official Go language server, for four things: understanding your Go codebase, navigating between definitions and references, identifying issues and suggesting refactorings. The first sample request is a navigation task, and the second asks for a refactoring.